**Q: Claude Code on Amazon Bedrock: do I have to export `AWS_REGION`, or will it pick up the region from my AWS config?**

It can pick the region up from your config. Claude Code 2.1.172 (June 10, 2026) made Amazon Bedrock read the AWS region from the config files in `~/.aws` when `AWS_REGION` isn't set. This matches the precedence that the AWS SDK uses. The files serve as the fallback: they are read for the region when the environment variable is missing.

If you aren't sure which value Claude Code ended up with, run `/status` in the session. It shows where the region came from, which helps when a shell variable and a config file disagree.